`incident-sitrep`, the status-report skill of Anthropic's claude-tag-oncall plugin, treats requested and scheduled sitreps differently. A sitrep someone asked for goes in the asking thread. Scheduled sitreps go top-level, run hourly or slower, and are shorter; they use a "no change" one-liner when nothing moved and stop by themselves at resolution. Customer-facing, exec and support versions are produced for a person to review and send.